Amara is a technical writer cleaning up her company's internal wiki. A page about retiring an old certificate from a tunnel has a draft line that guesses at a delete request, and she wants to check it against the Claude API reference.

The beta organization Tunnel Certificates endpoints, filed under MCP tunnels, consist of create, list, get and archive, so the operation she is looking for is Archive Tunnel Certificate. It is a POST request, and the action appears as the last segment of the path:

```
POST /v1/organizations/tunnels/{tunnel_id}/certificates/{certificate_id}/archive
```

Two placeholders are filled in: `{tunnel_id}` for the tunnel and `{certificate_id}` for the certificate being archived. Amara corrects the method to POST, adds the `/archive` suffix, and notes on the wiki page that the Claude API reference marks this endpoint **Deprecated**.